To see review cases across all the organizations an API key has reach into, a caller of the Claude platform's beta Compliance API makes a single GET request. Results arrive newest first unless ordered otherwise, and closed cases are included alongside open ones when `status` is left unset. The route below is the List Review Cases endpoint.

```
GET /v1/compliance/review/cases
```